**Q: I'm writing an exhaustive switch over elicitation answers in Bedrock Managed Agents: `accept`, `decline`, `cancel`, and throw on anything else. Good?**

Drop the throw. In the beta Managed Agents API on Amazon Bedrock, a `user.mcp_elicitation_response` event answers an `agent.mcp_elicitation`, an MCP server's request for a person to act. Its `response` has the types `accept`, `decline` and `cancel`, but the set is open and more types can be added.

When your client reads a `response` type it doesn't recognize, it should treat the elicitation as answered. Make that the default branch of your switch: mark the elicitation named in `mcp_elicitation_id` as answered, so an unfamiliar type neither crashes your app nor leaves the request showing as pending.